**Questions and answers: connecting Google Cloud storage for Enterprise Frontier Safeguards**

Enterprise Frontier Safeguards (EFS) is in beta. Its customer-owned storage option keeps a workspace's Sealed Safety Data in your own bucket.

*Where does the Claude Console setup start?*
It starts on the Data retention page: select **Organization**, then click **Connect storage**. Do this in the Anthropic organization whose workspaces will use the bucket. On Claude Platform, choose **Google Cloud Storage**.

*The button is gone, or the provider says **Not available yet**. What now?*
Your Anthropic account team handles both cases, as well as a **Connect storage** button that is unavailable.

*I use Claude Models on Google Cloud (Anthropic managed), and the dialog asks for a provider. Is that expected?*
No, it signals the wrong organization. In the right one, the dialog skips that choice and prefills the number of the project whose organization will use the bucket. Open the Claude Console from that project.

*Can two Anthropic organizations use one Google Cloud project?*
Do so only if you accept the access that project roles give. Viewers can download objects from all the project's buckets, including unsealed, readable Transcripts and Safety Case files. Editors and Owners can also alter or delete objects.

*The Admin API refused my External Storage request. Where is the reason?*
An External Storage is Anthropic's record of your bucket. In the Python, TypeScript, C#, Go, Java, PHP and Ruby SDKs, the error's text holds the whole response body, so look there for `error.details.error_code`. Rust is the exception: the text omits the body, and `error_code()` on the API error is the method to call.